A command or option of Claude Code's vulnerability-scanning plugin that refuses to work is a reason to look at the installed version. For the Claude Security plugin, the number to compare against is 0.13.1, and you want that release or a newer one. New versions normally arrive without action, because Claude Code handles plugin updates on its own. That stops being true when auto-update has been switched off, in which case update the plugin manually.